**Seeing which connector an approval covered**

To confirm which listing a Claude Enterprise organization just approved through the Admin API, look at the part of the Approve Connector Request response that carries the connector's `name`, `description`, `url`, `directory_url` and `id`, together with a `type` of `"directory_connector"`. That `id` is the same listing ID used as `directory_connector_id` in the request path. These six fields sit in the `directory_connector` object, which represents the directory connector that members requested. The Connectors API is in beta and is not offered to Claude Console organizations or to organizations with HIPAA readiness enabled.